**Questions and answers on the Code with Claude session "Building with Claude on Google Cloud"**

*Which technologies was the build supposed to use?*
The session listing on claude.com said the presenters would work with "Claude and Google Cloud alongside subagents, MCP servers, and custom skills." In that list, a subagent is a secondary agent handed a portion of the work, an MCP server exposes tools or data to a model over the Model Context Protocol, and a custom skill is a purpose-written set of instructions for a specific job.

*What were those tools meant to produce?*
The target was a feedback app. The listing described it as "spanning five roles and the full software lifecycle."

*How long was the build billed to take?*
Thirty minutes was the advertised time. Within that window the project was to go from zero to deployed, meaning it would begin with nothing built and end with the app deployed.

*Was the app prepared in advance or built on the spot?*
The listing billed the session as a live build, with the feedback app constructed during the session itself.

*Could attendees try the result?*
Yes, according to the listing. Attendees were told they could test the finished app once the session reached its end.

*Does the listing mention a recording?*
It does. The claude.com page for "Building with Claude on Google Cloud" shows the words "Watch recording" beneath the description.